Shorter response times alone don't show that tuning Claude's reasoning succeeded, since answers may have gotten worse. When a developer alters how Claude uses adaptive thinking (its per-request choice of whether to reason and for how long), latency is one of four things to compare. The others are how often Claude thinks, the output tokens used, and answer quality. Comparing all four on identical Claude API requests, with and without the change, is the practice called "Measure before you ship."